`thinking_mismatch_allowed` entries come one per affected block, so a single edit to earlier history yields an entry for each thinking block that follows it. They appear in the Claude Messages API's `input_transformations` array (beta header `thinking-binding-controls-2026-08-01`), and their `reason` is always `prefix_binding_mismatch`:

```json
{"type": "thinking_mismatch_allowed", "path": "messages.7.content.0", "reason": "prefix_binding_mismatch"}
```

The type is limited to requests without an explicit behavior. Once a request sets `thinking.block_binding.prefix_mismatch_behavior`, to either `"error"` or `"drop_block"`, it never receives this entry.